**Choosing fallback models for a conversation with async calls**

Once a Claude Messages API request includes the wait tool, a running result (`status: "running"`), or a late result, any model that takes over needs async tool support. This covers a model your own client code switches to, and models you list for server-side fallback, where an unsupported entry causes a 400 error. One setting has the API pass over unsupported models instead, though a refusal remains if none is left for its category. That setting is the `"default"` value of `fallbacks`:

```json
"fallbacks": "default"
```